**Giving Claude diagnostics and navigation for a language**

To let Claude see diagnostics and navigate code in a particular language while working in Claude Code, you need a language server connected through a plugin. The first choice is an official code intelligence plugin, which you install whenever one exists for your language. Writing your own declaration is for languages that those plugins don't cover. In that case the component to add is an LSP server, and its declaration belongs in `.lsp.json` at the plugin root.